Working in a local terminal session, a product analyst named Dale asks Claude to look up which integrations on claude.ai could reach his team's issue tracker and to recommend one. Last week the same request worked in a session running in the cloud.

Two built-in Claude Code tools handle this, and both are available in cloud sessions only. `SearchMcpRegistry` searches for claude.ai connectors by keyword. `SuggestConnectors` then suggests connectors from the results that `SearchMcpRegistry` returned. A local session has neither tool, which explains the difference Dale saw. He should open a Claude Code cloud session and ask again there, giving a keyword such as the name of the tracker, so that Claude can search first and suggest from what it finds.